**Q: One of my MCP tools runs a long loop. I believe the TypeScript SDK hands the handler an abort signal so that a call can be cancelled. Is that right?**

That's right. A handler registered with `server.registerTool` in the MCP TypeScript SDK receives the tool's arguments first and an object named `extra` second. `extra.signal` is an AbortSignal. The remote HTTP scaffold in the `build-mcp-server` skill (mcp-server-dev plugin) says to check it in long loops to support cancellation, and marks the spot in its `search_items` handler:

```typescript
async ({ query, limit }, extra) => {
  // extra.signal is an AbortSignal — check it in long loops for cancellation
  const results = await upstreamApi.search(query, limit);
  return {
    content: [{ type: "text", text: JSON.stringify(results, null, 2) }],
  };
},
```

The same scaffold's `get_item` handler takes only `({ id })` and leaves `extra` out.